Clients text and fax a real estate agent on his Zoom number, and he wants those messages copied into his own deal tracker. His nephew, who is writing the integration, wonders whether texts and faxes fall under the same permission.

They do, according to the Classic OAuth Scopes reference in the Zoom plugin from Anthropic's knowledge-work-plugins repository. The Zoom scope `phone:read`, a permission described as "View your phone information", lists six text-message APIs: Get user's SMS sessions, List user's SMS sessions in descending order, Get SMS session details, Get SMS by message ID, Sync SMS by session ID and List user's opt statuses of phone numbers. It also lists two for fax: Get extension's fax logs and Download fax file. Sending is listed elsewhere: Post SMS message and Send fax appear under `phone:write`, so a tracker that only reads messages is matched by `phone:read`.